Token counting (`messages/count_tokens`) and message creation on the Claude API each have their own rate limits, and the two are independent. A request to count tokens doesn't use up any of the message creation allowance. The reverse is also true: creating messages leaves the token counting allowance untouched. Token counting's limit is a requests-per-minute figure set by usage tier.